Five checks come first when a developer prepares to debug a Zoom WebSockets integration: confirm that the OAuth token is generated, that the subscription is configured, that the connection URL and auth are right, that the runtime is reliable, and that event processing semantics are sound, in that sequence. Quick probes, a fast decision tree and a WebSockets vs webhooks guardrail come after them. This is the layout of the "WebSockets 5-Minute Preflight Runbook" in the partner-built Zoom plugin for Claude, from the anthropics/knowledge-work-plugins repository.